**Q: A teammate archived a Claude Code self-hosted session. Will `--push-outcome-on-release` have saved its commits?**

Don't count on it. The flag's best-effort push of outcome branches isn't dependable for a session that someone archives or deletes, or whose runner they release from the session's menu. To save commits in those cases, have a `post-session` hook on the runner push `HEAD` to a rescue branch. Make the hook push even when nothing is uncommitted. A hook that pushes only after creating a snapshot commit, as Anthropic's example hook does, skips a session whose work was already committed, and those are the commits you want to rescue. Self-hosted environments are in public beta on Team and Enterprise plans.